The Connect workload wizard's connection test starts once the wizard has created the federation issuer, service account, and federation rule for Workload Identity Federation in the Claude Console. It listens for 15 minutes for a successful token exchange, in which a workload trades its identity provider's JWT for an Anthropic token. Trigger one from your workload in that time to confirm the setup. Should the time run out, all three resources persist, and the federation rule's detail page lets you run the test again.